An invoice for a Claude API integration might show only token costs, or token costs plus charges tied to how a tool was used. The token portion covers generated output and all input, including the `tools` parameter. Extra usage-based fees, such as a charge for each web search, can arise only from server-side tools, whereas client-side tools follow ordinary request pricing. Together, input tokens, output tokens and server-side usage fees make up tool use pricing.